A backend developer new to an on-call rotation would rather ask about his services in ordinary sentences, and he is unsure how to get connected and authorized in the first place. The Grafana Cloud plugin for Claude includes a component for this, named `grafana-cloud-mcp-tools`. According to the plugin's marketplace listing, it is for connecting to and using the Grafana Cloud MCP server effectively. That server is the hosted service behind the plugin, and it needs no local installation. The uses named include natural-language Grafana Assistant questions and observability investigations, which matches the way he wants to ask. Its topics include setup and OAuth authorization, the two steps he was unsure about. He gets `grafana-cloud-mcp-tools` by choosing "Add to Claude" on the Grafana Cloud plugin's listing, since it comes included with the plugin.